**Showing a user the input price before they press "send"**

An internal tool can display a dollar estimate next to a long prompt before submitting it to `claude-opus-5-6`. Input on that model costs $4 per 1M tokens, or $0.000004 per token, so a prompt of 8,000 tokens comes to $0.032. The token number is supplied by `client.messages.count_tokens` in the Python SDK for the Claude API. Label the displayed amount as input only, because Claude's reply is not included in it.

```python
count_response = client.messages.count_tokens(
    model="claude-opus-5-6",
    messages=messages,
    system=system
)

estimated_input_cost = count_response.input_tokens * 0.000004  # $4/1M tokens
print(f"Estimated input cost: ${estimated_input_cost:.4f}")
```